`ZCC_CHAT_ENTRY_ID`, `ZCC_VIDEO_ENTRY_ID` and `ZCC_ZVA_ENTRY_ID` are the three entry-point routing variables that the Zoom plugin's contact-center skill lists for Zoom Contact Center. `ZCC_CHAT_ENTRY_ID` serves web/chat entry flows, and `ZCC_VIDEO_ENTRY_ID` serves video engagement flows. `ZCC_ZVA_ENTRY_ID` is optional and handles Virtual Agent entry routing. All three values are found in Contact Center Admin -> Flows -> Entry Points. The plugin belongs to Anthropic's knowledge-work-plugins repository.